**What a JSON schema for structured outputs contains**

A JSON schema, as used with structured outputs in the Claude API, lists the fields that an app wants from Claude and the type of value that goes in each one, such as text or a number. It should hold only the fields that the app needs. Extra fields make replies from a model such as Claude Opus 5 slower and more expensive. An apartment repair app, for instance, might define just four: `unit`, `trade`, `urgent` and `summary`.